Splitting Claude spend by claude.ai project is a Claude Enterprise capability of the beta Usage and Cost Analytics API, and it depends on the organization having access to project tags. A Claude Console organization, or an Enterprise organization lacking that access, gets HTTP status `400` when it groups or filters by `claude_project_id` or by project tags. Including chat and session tags brings the project tag rules into play too. Parent organization keys are governed by separate rules.